**Q: I'm the IT lead deploying Claude Cowork across our enterprise. Before I get into checklists, what am I actually building?**

You are building delegation infrastructure, because users of Claude Cowork hand multi-step work to Claude and it executes that work on their behalf. The technical setup has three parts, each with its own job. Identity controls gate who can delegate work to Claude. Connectors, the links to tools such as Slack, Google Workspace, and M365, give Claude the tools to do the delegated work. Observability lets you, as an admin, see what is happening. Completing the technical setup is what deploys Cowork to your organization.